# From development habit to product architecture at Ambral

Ambral, a Y Combinator startup (W25) that builds AI-powered account management, shows how a way of writing software can become the design of the software itself. Its CTO and sole engineer, Jack Stettner, described the path in Anthropic's November 17, 2025 article on YC startups that build with Claude Code, Anthropic's agentic coding tool.

Stettner developed features in three phases: research and planning with Opus 4.1, then implementation with Sonnet 4.5. In the research phase, a series of subagents examined several areas of the codebase in parallel. This workflow beat the others he tried, and it was influenced by some of Dexter Horthy's work at HumanLayer. "I tried every coding tool, and I experimented with basically every model," Stettner said. "I just think Anthropic's models are the best at tool use right now, and that translates to code."

The product came to mirror the process. Stettner said that seeing how well Claude Code subagents helped him with development is what inspired him to use the same sub-agents in Ambral's research engine. He built that engine with the Claude Agent SDK. Every type of data has a dedicated Claude sub-agent, one that is an expert in understanding that data. When users chat with the system, and when Ambral builds automations for customers, these sub-agents retrieve and reason across usage data, Slack messages, meeting transcripts and product interactions.

His advice to other founders centered on context, the information a model has in front of it. When output was unexpected or low quality, he said, the cause was generally a contradiction somewhere in one of his prompts. He therefore recommended being very deliberate about what goes into a system prompt and about when to start a new conversation.